When a spec keeps changing after the build has begun, requirements are being reworked. A team can quantify that from the Git log: find the first plan.md commit for a change, then count how many spec.md commits for that change carry a later date. Here spec.md is the Claude-written requirements and design spec and plan.md is the plan file. Claude Academy's AI-native SDLC playbook names this count as the lagging indicator for its requirements and design play.